**Worked example: sending an approved MCP server list from the claude.ai admin console**

An administrator wants Claude Code users to add only approved MCP (Model Context Protocol) servers, namely the GitHub Copilot endpoint and the company's internal hosts. Server-managed settings fit this job, since they deliver `allowedMcpServers` (the allowlist) and `deniedMcpServers` (the denylist) from the claude.ai admin console.

The administrator delivers these settings:

```json
{
  "allowManagedMcpServersOnly": true,
  "allowedMcpServers": [
    { "serverUrl": "https://api.githubcopilot.com/*" },
    { "serverUrl": "https://*.internal.example.com/*" }
  ]
}
```

Server-managed settings are a managed settings source, and managed settings rank first in Claude Code's settings hierarchy. The `allowManagedMcpServersOnly` key works only in managed sources, and without it users could widen the allowlist in their own settings.

Once the policy applies, a user who runs `claude mcp add` for an unlisted server sees:

```
Cannot add MCP server "<name>": not allowed by enterprise policy
```

A server that was configured earlier and is blocked when Claude Code starts goes missing from `/mcp` and `claude mcp list` with no sign that policy is the cause, so the administrator tells affected users which servers are blocked.

One timing gap concerns Claude Desktop, which from v5.1231.0 checks user-added servers against the managed lists in local Code tab sessions by default. A session that begins before Claude Desktop has fetched the server-managed lists can get servers that those lists block.

The MCP lists are a single piece of the deployment. For SSO, SCIM, seat management, and a rollout playbook, the administrator turns to the Claude Enterprise Administrator Guide at https://claude.com/resources/tutorials/claude-enterprise-administrator-guide.